**Audience and prerequisites for Claude Code in Action**

Claude Code in Action, on Claude Academy, is written for developers who already use Claude Code for single prompts and want to move to longer, less supervised, team-wide workflows. Two things are expected before starting. The first is that existing habit of using Claude Code for single prompts, and the second is basic familiarity with Git and the command line.